Amara has a personal rule: she never passes instructions to a coding assistant without reading them. The rule comes up when the claims-intake agent at her phone repair business is flagged and she wants help with the repair.

Claude Managed Agents risk detection lets her keep the rule. For a flagged agent, the area labeled **Fix with Claude Code** holds a prompt and two controls:

1. **Show full prompt** displays the prompt so that she can read it.
2. **Open in** sends the prompt to Claude Code.

Amara clicks **Show full prompt**, compares the text with the recommendation under **What to do** in the finding, and then uses **Open in**. Had she preferred to make the change herself, **Open agent** was the other choice. Afterward she still updates or archives the agent's existing sessions, because they keep their original tools; archiving is permanent and can lose files.